An ERP assistant has a slow catalog lookup whose answer consists of `tool_reference` blocks. After speeding up the invoice export with async tools on the Messages API, the developer wants the same treatment for the lookup: reply immediately with `status: "running"` and deliver the blocks when they are ready.

The lookup can't work that way. A running result (the immediate reply) and a late result (a later `tool_result` with the same `tool_use_id`) follow the `content` rules of any `tool_result` block, with one difference: neither can contain `tool_reference` blocks.

The application therefore lets the lookup finish and sends the blocks in one final result, as the call's first result. The invoice export can stay async, since nothing in a tool's definition marks it as async and the application decides for each call how to answer.